Thousands of true-crime podcast episodes pass through a summarizing job that Wei built on Claude Haiku 5.5. A few come back declined, and he wonders whether the platform can hand those to another model for him or whether he has to write that step himself.

For this model, he writes it. Under Claude Platform's refusals and fallback feature, a declined request is marked `stop_reason: "refusal"`. There are two reasons for a developer to code the retry in the application: custom logic is needed, or the model has no server-side fallback. Claude Haiku 5.5 (`claude-haiku-5-5`) is in the second situation.

Wei's job therefore checks `stop_reason` after each call and resends a refused request to a second model, such as `claude-sonnet-5-5`. The first reason could apply to him on another model too, for example if he wanted his own rules about which episodes deserve a second attempt.